For months, a farming cooperative's only programmer has kept a hand-written loop alive: Claude proposes a shell command to clean up soil-sensor logs, his script runs it, and the output goes back. He wants ready-made tools instead. He prototypes against the Claude API, but the cooperative may deploy on Claude Platform on AWS, so he needs something offered in both places.

The agent toolset in Claude Managed Agents fits. It supplies built-in tools such as `bash`, `read`, `write` and `grep`, which Claude uses on its own within a session. Both the Claude API and Claude Platform on AWS offer it through the Managed Agents API, for all models, with beta status. He includes `agent_toolset_20260401` when creating the agent, which turns on every built-in tool by default, and uses the beta header `managed-agents-2026-04-01`. Amazon Bedrock is listed separately and lacks the web fetch and web search tools.